An application that gives Claude several tools through the Messages API needs a way to convey when each one should be used. The place for that guidance is the tool description, which the developer writes for every tool they define. Picking the wrong tool is one of the problems that can surface after basic tool use works, and Claude Academy's "Tool use with the Messages API" teaches writing descriptions that state when each tool applies.